**I saw that Claude has a `file` option for images. That's a path on my laptop, right?** *First week with the Messages API, and I was about to pass it `./photos/cat.png`.*

No, a local path isn't what `file` means. In the Claude Messages API, the `file` source type references an image that was uploaded through the Files API. The upload comes first, and the image block in your message then refers to that uploaded image.

For a picture that exists only on your disk, you have two workable routes. Upload it through the Files API and use `file`, or read the bytes, encode them, and send them with the `base64` source type and `media_type` set to `image/png`. The third source type, `url`, is for images that have a web address.